**Q: What URL and credentials do I use to create a Skill when Claude runs through Google Cloud, Anthropic managed?**

On Google Cloud (Anthropic managed), the project and the workspace ID are part of the URL, the location is `global`, and the path ends in `/invoke/v1/skills`. The Bearer token is an access token printed by `gcloud auth application-default print-access-token`. Send a multipart POST like this:

```bash
curl https://claude.googleapis.com/v1/projects/$ANTHROPIC_GOOGLE_CLOUD_PROJECT/locations/global/workspaces/$ANTHROPIC_GOOGLE_CLOUD_WORKSPACE_ID/invoke/v1/skills \
    -H 'Content-Type: multipart/form-data' \
    -H 'anthropic-version: 2026-10-21' \
    -H "Authorization: Bearer $(gcloud auth application-default print-access-token)" \
    -F 'files[]=@/path/to/file'
```

Set `$ANTHROPIC_GOOGLE_CLOUD_PROJECT` and `$ANTHROPIC_GOOGLE_CLOUD_WORKSPACE_ID` before running it. The Skill's files travel in `files[]`, as they do on the Claude API's Create Skill endpoint.